**Third-party tool output today, trusted memory tomorrow**

A tool run by another company returns text containing hidden instructions, and a Claude Managed Agents agent is tricked into saving them to its memory store, the beta feature that persists text across sessions. The next session reads that entry as trustworthy. User prompts and web pages can deliver the same attack. The write succeeded because the store had the default mode, `read_write`. For reference material, shared lookups, and any store that needs no agent edits, the defense is attaching it with an explicit `"access": "read_only"`.